**Q: If I build an MCP App, I assume I still have to write a backend API, an auth layer and state handling so the UI can fetch new data?**

No, that list describes what a standalone web app would need. An MCP App, the interactive HTML interface that a Model Context Protocol (MCP) server returns for display in the chat, gets bidirectional data flow through existing MCP patterns. In one direction, the app can call any tool on the MCP server. In the other, the host (the application rendering the app, such as Claude Desktop) can push fresh results to it. A separate web page would have to supply its own API, authentication and state management to get the same exchange.